**`stop_reason` and `stop_details.category` after a classifier stop**

Two response fields describe a safety classifier stop on Claude Opus 5.6 in the Claude API. `stop_reason` holds `"refusal"`, and it arrives in a normal response, not in an API error. `stop_details.category` names the refusal's category, but only for refusals that have one, so code should allow for a refusal without a category. The Java and PHP SDKs spell the second field `stopDetails.category`. In the C# and Go SDKs it is `StopDetails.Category`.